The writing is done. Leila, a freelance web developer, has saved the file for a new autonomous helper in a client's Claude Code plugin, and she wants to know what remains before handing it over.

Her helper is an agent, and the workflow in the plugin-dev toolkit's agent-development skill ends with three steps for it. First, she validates the agent with `scripts/validate-agent.sh`, which checks the file's structure. Second, she tests its triggering with real scenarios. The skill's approach is to use phrasing similar to the agent's triggering examples, check that Claude loads the agent, and verify that it provides the expected functionality. Third, she documents the agent in the plugin's README.

These are steps seven, eight and nine of the nine-step workflow, and they follow the writing of the frontmatter, system prompt and trigger scenarios.